Weeks ago, Owen turned on encryption for the credentials file that the MCP Inspector keeps on his headless server, and it went smoothly. Adding a key later is safe, because the next write upgrades a plaintext file in place. Today he replaced the key with a freshly generated one, and all his saved tokens and `env` values seem to be gone.

Changing or losing the key of the Inspector's file secret store is not safe. A file that no longer decrypts reads as empty, and the MCP Inspector refuses to overwrite it. Owen has two ways to recover. He can restore the old key in the file that `MCP_INSPECTOR_SECRET_KEY_FILE` points to (or in `MCP_INSPECTOR_SECRET_KEY`), or, if that key is gone for good, he can delete the secrets file and enter the values again.